Deciding whether to recommend a bid calls for three kinds of evidence. One is what comparable past jobs actually cost, taken from closed work orders in the plant's ERP system, NetSuite or Infor M3. Another is the number and severity of constraint violations from the earlier manufacturability check, along with whether each has a plausible workaround. The last is the job's distance inside or outside the plant's demonstrated envelope. Where the estimator's priorities are known, they set the weighting. These inputs make up step 2 of the bid/no-bid process in `customer-inquiry-intake`, a skill in Anthropic's Claude for Manufacturing plugin.